**Is `release` a server-only value?**

*Question:* I added the release number to `cma-server-values.yaml` for our Kubernetes upgrade of self-hosted Claude Managed Agents to 0.20.0. We have two sandbox values files as well. I figure they can stay untouched?

*Answer:* They need it too. `cma-server-values.yaml` is the server values file, and each sandbox values file (`cma-values.yaml`, for instance) is treated the same way. Copy all three into the top directory of the new archive, and give each copy this line at the top level, not nested under another key:

```yaml
release: 0.20.0
```

Where the line is missing, `helm upgrade` fails. Edit the copies and keep the originals for a rollback.